**Tagging one request with its conversation**

A chat application written in PHP may want the OpenTelemetry tracing of a given Claude API request to carry the ID of the conversation it belongs to. With the Anthropic PHP SDK, the ID is passed on the call itself, for example on `$client->messages->create(...)`. Add a `requestOptions` argument, nest an `openTelemetry` array in it, and put the ID under `conversationId`.

```php
$client = new Anthropic\Client();

$message = $client->messages->create(
    maxTokens: 1024,
    messages: [['role' => 'user', 'content' => 'Hello, Claude']],
    model: 'claude-opus-5-6',
    requestOptions: ['openTelemetry' => ['conversationId' => 'conv_42']],
);
```